A tester on a remote board-game site arrives ten minutes late to a match and sees empty tiles, although the other players have had their cameras on since the start.

This is a mid-session join, and the Zoom plugin's Session Join Pattern example for the web Zoom Video SDK has a separate function for it, `renderExistingParticipants()`, called after video and audio are started. (The Zoom plugin is a partner-built Claude plugin in Anthropic's knowledge-work-plugins repository.) The function waits 500 ms so that all participants are loaded, then loops over `client.getAllUser()`. It attaches video for every user whose `bVideoOn` is true and whose `userId` differs from the current user's.

```javascript
await new Promise(resolve => setTimeout(resolve, 500));

const users = client.getAllUser();
const currentUserId = client.getCurrentUserInfo().userId;

for (const user of users) {
  if (user.bVideoOn && user.userId !== currentUserId) {
    const element = await stream.attachVideo(user.userId, VideoQuality.Video_360P);
    document.getElementById(`video-${user.userId}`)?.appendChild(element);
  }
}
```